Prerequisites for linking in Anthropic's Verification Portal include two that concern the cloud accounts themselves. If your company has both internal use and customer use of Claude, each use goes in its own account. If you're linking a Microsoft Azure subscription, a Claude model must already be deployed in Microsoft Foundry within that subscription. The deployment condition is specific to Azure, while the separation rule matters only when both uses exist.